**Q: I've been using Claude Code inside the StockPilot workshop folder, and it keeps walking me through its thinking before it touches a file. Is the repo configured to make it do that?**

Yes. The StockPilot workshop in anthropics/cwc-workshops includes a `.claude/CLAUDE.md` file that tells Claude Code to "explain-then-edit". Claude Code still makes the change you ask for, but it shows the reasoning first. The workshop includes Claude Code to help participants iterate and especially to help them learn as they work. It also suggests prompts that suit this style, such as "explain the F1 transcript", "what does list_low_stock return and why is that expensive?" and "diff LEGACY_PROMPT against the reorder-policy skill".